# Finding where the gateway snippet must live

An administrator of a Claude Desktop-only machine needs to know which client-side source Claude Code selected, because that one has to hold the Claude apps gateway keys `forceLoginMethod`, `forceLoginGatewayUrl`, and `parentSettingsBehavior: "merge"`. The answer is one of three values: `plist`, `hklm`, or `file`. It appears as `policyOrigin` on the `managed` entry of the `sources` list, which you get by calling `resolveSettings()` from the Agent SDK on that machine.